**Q: A response with no content, just a couple of tokens, and a stop reason claiming Claude finished normally. Is the API glitching?**

This is known behavior of the Claude Messages API. Claude sometimes returns an empty response, exactly 2–3 tokens with no content, with `stop_reason: "end_turn"`. It typically happens when Claude determines that the assistant turn is complete, particularly after tool results.

Look in your message history for two common causes:

1. **Text blocks placed immediately after tool results.** The history then shows user text following every tool result, and Claude ends its turn to follow that pattern.
2. **Claude's completed response sent back with nothing added.** Claude already determined that it was done, so it stays done.